The growth-pulse skill is part of Anthropic's small-business plugin, which lives in the GitHub repository anthropics/knowledge-work-plugins. Its reference file, `small-business/skills/growth-pulse/reference/thresholds.md`, sets green, yellow and red status cutoffs for five views: channel trend, funnel conversion, campaign return, product performance and customer sentiment. The file describes these cutoffs as SMB (small and medium-sized business) defaults, and says they should be tuned to the owner's actual targets.